A desktop publishing specialist receives a batch of images to drop into a report. Some have gray backdrops, one is far wider than the page, and several turn soft when printed. She asks the research team what the files were supposed to look like.

The answer is written in Task 4 (Chart Generation) of the initiating-coverage skill, from Anthropic's anthropics/financial-services repository. The output requirements say all chart files must be:

- 300 DPI (dots per inch), for print quality
- 6-10 inches wide, the standard size for embedding in Word
- on a white background, for a professional appearance
- in PNG format, for lossless quality
- ready for immediate Word embedding

Word is the target because the next step, Task 5 (Report Assembly), embeds the charts in a DOCX report. Her gray, oversized and soft images each miss one of these requirements.